A research organization deciding how to introduce Claude Science can start small and widen access in stages: foundation work, a pilot limited to one or two computational groups, and then expansion across R&D. Claude Cowork and Microsoft 365, which serve document work, arrive in parallel when neighboring functions pull for them. Anthropic expects most successful rollouts to take this order, and it sets out the three phases in the adoption roadmap of its Claude Science product guide.